**Which Claude models can give a 400 when I carry a conversation into a new message thread with different tools?**

The affected models are Claude Fable 5.2, Claude Mythos 5.2, Claude Fable 5.1, Claude Mythos 5.1, Claude Opus 5.6, Claude Opus 5.5, Claude Sonnet 5.6, Claude Sonnet 5.5 and Claude Haiku 5.5. On these, changing `system` or `tools` invalidates the `thinking` and `redacted_thinking` blocks already in the conversation, and the create request for the new thread can fail with a 400.

This applies whether the new message thread (a beta Messages API feature that stores the conversation server-side) comes from the SDK thread helper or from a new beta tool runner that inherits the conversation. To avoid the error, send the history with every such block left out. The trade-off is that the model replies without that earlier reasoning.